A new lab, a new direction, mentoring trainees and grant cycles are occasions for a principal investigator to draw on Skills 1, 3, 4 and 6, covering ideation, impact, parameters and adversity, as ongoing work built into lab culture. A new position, independent project planning or a fellowship application calls instead for 1-2 weeks of intensive planning by a postdoc, using all nine skills and stressing independence and risk management. Both recommendations come from the scientific-problem-selection skill in the Bio-Research plugin of Anthropic's knowledge-work-plugins repository.